Silence is the symptom that Hamid is chasing. His Model Context Protocol (MCP) client talks to a recipe-planning server on protocol version `2026-07-28`. The server declares that it can send diagnostics, yet none arrive when a request runs.

In MCP Logging, the client asks for log messages one request at a time. To receive them for a specific request, it includes `io.modelcontextprotocol/logLevel` in that request's `_meta` metadata:

```json
{
  "_meta": {
    "io.modelcontextprotocol/logLevel": "debug"
  }
}
```

The server MUST NOT emit `notifications/message`, the log notification, for a request that lacks this field, so the silence is correct behavior. Hamid has to add the field to each request that he wants logs for. Even then the server MAY send messages but is not obliged to. Logging is deprecated as of `2026-07-28`, and existing implementations SHOULD migrate to `stderr` (stdio transports) or OpenTelemetry.